The clinical-trial-protocol skill in Anthropic's anthropics/healthcare repository says the clinical data required for a 505(b)(2) application, the pathway for a modified approved product, varies based on the change. Such an application may leverage safety and efficacy data from the Reference Listed Drug (RLD) for some aspects. According to the skill, it typically requires one pivotal trial plus bridging studies. Its examples are BA/BE (bioavailability/bioequivalence) studies, dose-ranging studies, and pharmacokinetics (PK) in a new population.